# Test plan for a custom browser toolset loop

Use these checks on any agent that runs the beta browser toolset from Anthropic's Python or TypeScript SDK without the tool runner. The *driver* is your subclass of `BetaAbstractBrowserToolset20260801`, and a *toolset call* is a `tool_use` block addressed to it.

| # | Scenario | Expected behavior |
| --- | --- | --- |
| 1 | The response has no toolset calls | The assistant content is appended to `messages`, then the loop exits |
| 2 | Three calls, all succeed | They run in order, and one `user` message carries three results |
| 3 | Three calls, the first fails | Only the first runs, and the `user` message still carries three results |
| 4 | A turn fails, then the next turn has valid calls | The new calls run |
| 5 | Every response contains calls | The loop ends at its cap |

**Check 3** enforces the browser use tool's rule: execution halts at the first failed call of a turn, while each later call is still given a `tool_result`. Assert that both skipped answers carry `is_error`, the call's `toolset_name`, and this content, character for character:

```text
Not executed: an earlier action in this turn failed.
```

The SDK tool runner sends the same answer.

**Check 4** catches a failure flag declared outside the turn. The flag is set from each result, with `failed = bool(result.get("is_error"))` in Python or `failed = result.is_error === true` in TypeScript, and it must return to false before each turn's calls.

**Checks 1, 2 and 5** verify the loop's frame. Each turn calls `client.beta.messages.create`, stores `{"role": "assistant", "content": response.content}`, and either breaks or appends `{"role": "user", "content": results}`. Anthropic's example sets the cap at `MAX_TURNS = 10`.